Teams at a logistics school pick models from a dropdown in an internal gateway, and the admin wants a badge beside each one that can receive front-of-queue handling. His first draft puts the badge on every Claude model.

That overstates it. Service tiers, the legacy Claude API feature that includes Priority Tier, are available on select models only. The Messages API on the Claude API offers them on seven: Claude Fable 5, Claude Opus 4.8, 4.7, 4.6 and 4.5, Claude Sonnet 4.6, and Claude Haiku 4.5. A Python allowlist captures this:

```python
SERVICE_TIER_MODELS = {
    "claude-fable-5",
    "claude-opus-4-8",
    "claude-opus-4-7",
    "claude-opus-4-6",
    "claude-opus-4-5-20251101",
    "claude-sonnet-4-6",
    "claude-haiku-4-5-20251001",
}
```

The badge text should add that Priority Tier also requires an existing commitment for that specific model version, that such commitments are no longer available for purchase, and that Managed Agents does not offer service tiers.